Older files can expire, and earlier versions can be removed, when you shorten the expiry period on an Amazon S3 bucket used as customer-owned storage for Enterprise Frontier Safeguards (EFS, in beta). This happens because the new number of days applies to Safety Case files and team responses already stored there. The value in question is `ReviewExpiryDays` in the CloudFormation template, or `review_expiry_days` in the Terraform file.